Marcus, a grant writer, moves between funders during the day and jots down which Claude conversation belongs to which budget line. His organization is on Claude Enterprise, and an Owner has allowed a tag on chats and sessions, so he can label work outside projects directly.

He clicks "+" in the message box, selects "Tags," and picks a value. Other ways to do it:

- Type `/tags` in a chat or a new Cowork task.
- For a Cowork task already running, use the menu on the task's name.
- Type `/tags` in the Claude Code terminal or VS Code (2.1.345 or later).

A chat can have up to five tags, with one value each. A tag applies from his next message. If Claude is still working when he changes a tag, the rest of that work may count under the new tag, so he should wait until it finishes.